**Maintainer's note for a C# service on Amazon Bedrock `bedrock-runtime`**

This service calls Claude through `AnthropicBedrockClient` and attributes each request to an end customer with a user profile ID. Amazon Bedrock expects that ID in a top-level body field named `user_profile_id`.

*Why the field is added by hand.* The package came from the standard install commands for the Bedrock SDK, and those commands might give you an earlier version. With an earlier version, the request stays unattributed unless the code puts `user_profile_id` into the body itself.

*Which option does it.* In C#, the option is `MessageCreateParams.FromRawUnchecked()`. It replaces the whole request body, so whatever is passed to it must be the complete request. Passing only the ID is wrong:

```json
{"user_profile_id": "uprof_011CZkZCu8hGbp5mYRQgUmz9"}
```

The correct value holds `model`, `max_tokens`, `messages` and every other field of the request, with `user_profile_id` beside them.

*What must stay untouched.* The SDK builds the URL from the body's `model` and, on a streaming call, from `stream: true`. Carry both over exactly as they were, and don't edit the other fields.

*If a snippet arrives from another language.* TypeScript's option, `body`, also replaces the whole body. The remaining options have different names: `extra_body` in Python, `option.WithJSONSet()` in Go, `.putAdditionalBodyProperty()` in Java, `extraBodyParams` in PHP, `request_options: {extra_body: {...}}` in Ruby and `.extra_field()` in Rust. A snippet from one of those languages that supplies just the ID can't be copied into C# as written.

*One model exception.* Omit the ID on requests for Claude Opus 4.1, where it can cause a `400`.